**Two citations share the number 20. Are they overlapping?**

*My test document is "The grass is green. The sky is blue." One Claude citation ends at 20 and the next begins at 20. I expected 19 or 21 somewhere.*

They don't overlap. For plain text documents, the Claude API counts characters from 0 and treats the end index as exclusive. The first citation runs from 0 to 20 and covers "The grass is green. " with its trailing space, so character 20 belongs to the second one:

```json
{
  "type": "char_location",
  "cited_text": "The sky is blue.",
  "document_index": 0,
  "document_title": "My Document",
  "start_char_index": 20,
  "end_char_index": 36
}
```

A `char_location` citation carries the quoted passage, the document's index and title, and the two character positions. Python slices follow the same convention, so `text[20:36]` returns the cited sentence.